A team that keeps its skills in GitHub can mount that repository on a session and have the skills loaded from it. A team that prefers to tie them to the agent can attach them there. Both options belong to Managed Agents, which supports Agent Skills, the reusable instructions and resources that specialize Claude. For attachment to the agent, the field is its `skills` array; the Messages API differs and uses `container.skills`.